"Where does the sign-in get saved, so I can load it and hand it to the client?" asks Marisol, who is prototyping a meal-plan generator for a gym on her laptop. She has already run `ant auth login` and is about to write a loader function.

No loader is needed. A Claude SDK client constructed with no arguments finds the access token that `ant auth login` stored on the computer and uses it automatically. Her colleague working with the Java SDK gets the same result by creating the client with `fromEnv()`.

Other credentials can take priority over the sign-in. When `ANTHROPIC_API_KEY` is set, the SDK uses that key and doesn't look for a CLI sign-in, and a credential passed to the SDK in code comes ahead of that variable.